A community theater's stage manager wants to send cue sheets to the crew straight from her chats with Claude. Before linking any account, she asks a practical question: what access is she handing over, and can she take it back after the run closes?

The WeTransfer plugin's listing in the Claude marketplace addresses this. According to the listing, the user signs in securely with a WeTransfer account. The assistant only ever gets permission to send files on the user's behalf, and it never sees the WeTransfer password. The listing also states that the user can disconnect at any time to revoke access. For the stage manager, that means she signs in with her WeTransfer account, sends cue sheets during the run, and disconnects whenever she chooses to end the permission.